Dana runs a small accounting practice, and most of her staff's week goes to routine production work in clients' books. She already uses Claude and wonders whether that work can be handed off from the tool she has open all day.

Meridian Connector for Xero is a listing in the Claude plugin marketplace, at claude.com/marketplace/plugins, that is aimed at this. It lets accounting teams delegate client accounting and production work to Meridian Starter, and the delegation is done from Claude or Cowork. The listing describes the purpose as freeing up the accounting team's time, in its words: "Delegate client production work to Meridian Starter from Claude or Cowork and free up your accounting team's time." Dana would find the plugin on its marketplace page, which has an "Add to Claude" button.